**Where programmatic tool calling runs: platforms, APIs and model families**

Programmatic tool calling is the Claude Platform feature that lets Claude write code which invokes your tools from inside a code execution container, so a multi-tool workflow needs fewer round trips through the model. You reach it through the Messages API, and only select models support it. Managed Agents does not offer it.

Four platforms expose the feature through the Messages API:

1. The Claude API
2. Claude Platform on AWS
3. Claude Models on Google Cloud (Anthropic managed)
4. Microsoft Foundry (hosted on Anthropic)

The Claude API has the longest model list. Grouped by family, its Messages API supports programmatic tool calling on these models:

* **Fable:** Claude Fable 5.2, Claude Fable 5.1 and Claude Fable 5
* **Mythos:** Claude Mythos 5.2, Claude Mythos 5.1, Claude Mythos 5 and Claude Mythos Preview
* **Opus:** Claude Opus 5.6, Claude Opus 5.5, Claude Opus 5, Claude Opus 4.8, Claude Opus 4.7, Claude Opus 4.6 and Claude Opus 4.5
* **Sonnet:** Claude Sonnet 5.6, Claude Sonnet 5.5, Claude Sonnet 5 and Claude Sonnet 4.6
* **Haiku:** Claude Haiku 5.5

That makes nineteen models on the Claude API. Claude Mythos Preview is the one entry unique to this platform: it isn't listed for programmatic tool calling on Claude Platform on AWS, Claude Models on Google Cloud (Anthropic managed), or Microsoft Foundry (hosted on Anthropic). Because the lists differ between platforms, support depends on the pairing of a model with a platform, and both have to be checked.